# Design note: where "do not push" should live in Claude Code

**Question.** A team wants Claude Code not to run `git push`. Several mechanisms look as if they could deliver that, and they differ in how much they guarantee.

**Option 1: say it in the conversation.** Auto mode is the permission mode between Manual, where you approve most actions, and `bypassPermissions`. In it, Claude proceeds without routine approvals while a classifier model checks actions in a fixed order before they run. Typing `don't push until I've reviewed` has a real effect, since the classifier treats the sentence as a block signal. Two weaknesses remain: the classifier is a model reading the transcript, and the sentence may vanish when the conversation compacts. This suits a passing wish within one session.

**Option 2: rely on the sandbox.** In auto mode the sandbox continues to confine the shell commands it wraps, which limits their filesystem and network access. It is not a security boundary.

**Option 3: write a deny rule.** The harness applies it without consulting the model:

```json
{
  "permissions": {
    "deny": ["Bash(git push *)"]
  }
}
```

Deny rules hold in every permission mode. That includes `bypassPermissions`, which skips most prompts and safety checks and is therefore reasonable only in an isolated container or VM. Rules match tool calls rather than intent.

**Decision.** Anything that matters goes in a deny rule, and the spoken instruction is a convenience on top.

**Scope.** For one repo, the rule is committed in `.claude/settings.json`. If the restriction is a security team's policy, it belongs in managed settings, which the organization owns and distributes from the admin console, through MDM, or in a `managed-settings.json` file.